**Our office manager needs just one page inside Billing. Can a Claude Enterprise custom role expose that page and hide the rest of the area?**

No, admin permissions aren't that fine-grained. They work per admin area (Billing, Analytics, Privacy and so on), and within an area a role receives all of View or all of Manage. Individual pages and settings can't be granted or restricted separately.

On the role's Permissions tab, each area takes one of three values:

- **No access:** the area doesn't appear in the member's organization settings.
- **Can view:** the member has read-only access to the area.
- **Can manage:** the member has full read and write access, which includes viewing.

For your office manager, the choice is between read-only access to all of Billing, full control of all of Billing, or neither.